A refactor of a coworking space's room-booking assistant dropped the member identifier from second and later turns. Those turns now fail with a 404, and the app's handler responds by resending the entire chat.

The assistant uses Claude API message threads, a beta (header `message-threads-2026-08-12`) where a create request starts a stored conversation and continue requests extend it. Its identifier is a `passthrough` user profile ID. That ID has to be the same on all requests of a thread or absent from all of them. A continue request that adds, changes or omits it, compared with the create request, returns `thread_not_found`.

Because the omission here was a bug, the better fix is to restore the original ID and retry the continue request. Replaying the full conversation in a new create request can lose earlier thinking blocks.